**Worked example: from a created meeting to a Meeting SDK join**

A developer creates a Zoom meeting through the Zoom REST API and wants a user to enter it through a Meeting SDK integration. This example follows the guidance in the REST API skill of the Zoom plugin, a partner-built Claude plugin in Anthropic's knowledge-work-plugins repository.

**Step 1: Look at what meeting creation returned.** The skill says the developer typically receives a `join_url`, a `start_url`, and the `id`, which is the meeting number that identifies the meeting.

**Step 2: Pick the right value.** A field named `join_url` looks like the obvious input for a join. The skill says otherwise: developers usually do not pass `join_url` to the Meeting SDK. The pair to use is the meeting number and the SDK signature.

**Step 3: Gather the inputs.** Meeting SDK integrations generally use four things:

| Input | What it is |
|---|---|
| `meetingNumber` | the meeting id |
| Meeting SDK signature | generated server-side |
| `role` | 0 or 1 |
| passcode | needed only if the meeting requires one |

Here the developer supplies the `id` from step 1 as `meetingNumber` and has the server generate the signature. If this meeting requires a passcode, it is supplied too.

**Step 4: Set the role.** The skill gives `role` two values: 0 means join and 1 means start. This user is entering the meeting and not starting it, so `role` is 0. A flow built to start the meeting would use 1.